**Command hooks**

Command hooks are the Claude Code hook type that executes bash commands for deterministic checks, according to the plugin-dev hook-development skill. The skill writes one like this:

```json
{
  "type": "command",
  "command": "bash ${CLAUDE_PLUGIN_ROOT}/scripts/validate.sh",
  "timeout": 60
}
```

It advises using command hooks for fast deterministic validations, file system operations, external tool integrations and performance-critical checks.